Each quarter, a real-estate brokerage's agent should produce a slide presentation of local listings and read the PDF flyers that sellers send in. The developer has set aside a week to write and upload file-handling instructions.

That week is unnecessary. Claude Managed Agents (beta) offers pre-built Anthropic skills for common document tasks: `pptx` for PowerPoint, `xlsx` for Excel, `docx` for Word, and `pdf` for PDF. They already exist in every workspace, so nothing has to be created first. Each one is attached with a `skills` entry whose `type` is `anthropic` and whose `skill_id` is the short name. In Python:

```python
import anthropic

client = anthropic.Anthropic()

agent = client.beta.agents.create(
    name="Listings Presenter",
    model="claude-opus-5-6",
    system="You prepare listing presentations.",
    skills=[
        {"type": "anthropic", "skill_id": "pptx"},
        {"type": "anthropic", "skill_id": "pdf"},
    ],
)
```

Adding Excel later means one more entry, `{"type": "anthropic", "skill_id": "xlsx"}`.